**Q: Hi! My coding agent chats about all sorts of things, but I only want deployment details kept between sessions. Which option do I set on the memory tool?**

Use your prompt, because the tool entry has no such option. `{"type": "memory_20250818", "name": "memory"}` is the entire configuration of the Claude API memory tool. To guide what Claude saves under `/memories`, state the scope in plain language, following the pattern "Only write down information relevant to <topic> in your memory system." For your agent, that becomes:

```text
Only write down information relevant to deployment in your memory system.
```

This sentence is guidance for Claude. Your application's handler still performs every write, so any validation of file contents belongs in that handler code.